**Updating dependency files for a move from Amazon Bedrock to Claude Platform on AWS. What are the package names, and is the client stable?**

The platform-specific client is in beta. In Python it is `AnthropicAWS`, replacing `AnthropicBedrockMantle` (for `bedrock-mantle`) or `AnthropicBedrock` / the Bedrock SDK (for `bedrock-runtime`).

| Language | Package |
| --- | --- |
| Python | `anthropic[aws]` |
| TypeScript | `@anthropic-ai/aws-sdk` |
| C# | `Anthropic.Aws` |
| Go | `github.com/anthropics/anthropic-sdk-go/v2/aws` |
| Java | `com.anthropic:anthropic-java-aws` |
| PHP | `anthropic-ai/sdk` |
| Ruby | `anthropic` |
| Rust | `anthropic --features aws` |

These take the place of Bedrock packages such as `anthropic[bedrock]` and `@anthropic-ai/bedrock-sdk`. PHP and Ruby keep the package names they use for Bedrock.

```python
from anthropic import AnthropicAWS

client = AnthropicAWS()
```